`claude-haiku-5-5` identifies Claude Haiku 5.5 on Claude Platform on AWS, on Microsoft Foundry, and on both forms of Claude Models on Google Cloud. The Claude Haiku 4.5 IDs that it replaces differed by platform:

| Platform | Claude Haiku 4.5 ID |
| --- | --- |
| Claude Platform on AWS | `claude-haiku-4-5` |
| Microsoft Foundry | `claude-haiku-4-5` |
| Google Cloud (Anthropic managed) | `claude-haiku-4-5-20251001` |
| Google Cloud (Google managed) | `claude-haiku-4-5@20251001` |